To find the ICD-10-PCS codes for a laparoscopic appendectomy in Claude, search procedures for "appendix" and "percutaneous endoscopic" instead of the everyday name of the operation. ICD-10-PCS describes inpatient procedures in standardized terminology, so anatomical terms and root operations (for example "resection") are the right search input. Searches of this kind run through `search_codes`, a tool of the ICD-10 connector.